A fleet-maintenance chatbot can't upgrade yet from its earlier Anthropic SDK for Amazon Bedrock (`bedrock-runtime`), and its requests aren't attributed to the garage that sent them. An earlier version leaves them unattributed unless the developer adds the user profile ID, which identifies the end customer, to the request body as `user_profile_id`. The option for doing that depends on the language:

- Python: `extra_body`
- Ruby: `request_options: {extra_body: {...}}`
- TypeScript: `body`
- PHP: `extraBodyParams`
- Java: `.putAdditionalBodyProperty()`
- Go: `option.WithJSONSet()`
- C#: `MessageCreateParams.FromRawUnchecked()`
- Rust: `.extra_field()`

TypeScript and C# need extra care: there the option replaces the whole body, so every field of the request goes in alongside `user_profile_id`. The ID stays out of requests for Claude Opus 4.1, where it can cause a `400`, and out of batch inference jobs.